**From one request to several product descriptions**

Producing multiple descriptions of an eco-friendly water bottle takes two Python statements in the Claude Cookbook orchestrator-workers recipe. The first supplies the planning and worker templates, and the second supplies the request along with an audience and a list of three features.

```python
orchestrator = FlexibleOrchestrator(
    orchestrator_prompt=ORCHESTRATOR_PROMPT,
    worker_prompt=WORKER_PROMPT,
)
results = orchestrator.process(
    task="Write a product description for a new eco-friendly water bottle",
    context={
        "target_audience": "environmentally conscious millennials",
        "key_features": ["plastic-free", "insulated", "lifetime warranty"],
    },
)
```

The object doing the coordination is a `FlexibleOrchestrator`, and `process` is its entry point.